**Our organization owns the plugin and scanning is fine, yet my Claude Tag Bundle update still says `plugin_not_available`. One team did customize its install setting. Related?**

Yes. If any group of members has its own installation setting for the plugin, the Claude Tag API (beta, Claude Enterprise only) refuses to add it and returns `400` with that code. Two administrator choices block it as well: setting the plugin to `not_available`, or setting its marketplace's default to `not_available` when the plugin has no organization-wide setting. Seeing `not_available` isn't conclusive by itself, though. The value also appears when nobody chose a setting, and in that case it doesn't prevent the add.